**Finding, moving and completing tasks: three skills compared**

Task Manager for GoHighLevel is a plugin listed in the Claude marketplace (claude.com/marketplace/plugins). From the chat, it offers a plan for today, overdue and open tasks by person, new tasks written in plain words, new dates and done marks, plus project boards if the user's GoHighLevel location has Project Management switched on. Three of its skills work on tasks that already exist, and they differ in what they do with them.

| | find-tasks | move-tasks | complete-tasks |
|---|---|---|---|
| Action | Searches tasks | Changes date, owner or text | Marks tasks done or opens them again |
| Reach | Open, overdue or done tasks | One or many tasks | One or several tasks |
| What it shows | Who has how much to do | Old and new values, before the change | Exactly which tasks are affected, before the change |
| Typical request | Which tasks are open or late; what a colleague is working on | Move everything overdue to Monday; hand over a colleague's tasks | Done, finished, called or sent it, tick off, close |

The find-tasks skill answers questions. A search can be narrowed by owner, customer, date or words.

The other two skills alter GoHighLevel data, and both act only after approval. With move-tasks, the user sees the before and after values of whatever is changing. With complete-tasks, the user sees the precise tasks that would be marked done or reopened. Reopening a finished task therefore belongs to complete-tasks, while giving a task a new date or a new owner belongs to move-tasks.